`user_id` and `workspace_id` in the example response of the Claude API's Get Workspace Member endpoint each start with a different prefix. The user ID begins with `user_`, and the Workspace ID begins with `wrkspc_`, an abbreviated form of the word workspace.

```json
{
  "type": "workspace_member",
  "user_id": "user_01WxYzAbCdEfGhJkMnPqRsTu",
  "workspace_id": "wrkspc_01AbCdEfGhJkLmNpQrStUvWx",
  "workspace_role": "workspace_admin"
}
```